Amara, a backend engineer, installed a formatter plugin in Claude Code with several terminals open. The download seemed fine, yet the install stopped with a long message about being unable to move files, and a code she didn't expect:

```text
Could not move the new copy of this plugin version into /home/user/.claude/plugins/cache/acme-tools/formatter/1.2.0: the new copy or the version folder stayed busy while the install ran (ENOTEMPTY)
```

The message makes sense once you know how Claude Code installs a plugin. It downloads a fresh copy of the plugin's files, then moves that copy into the version's folder in the plugin cache, which lives under `~/.claude/plugins/cache`. `Could not move the new copy of this plugin version into <path>` means this second step failed. The usual cause is another program using the folder while the install ran. The value in parentheses, `ENOTEMPTY` in Amara's case, is the file-system code.